**Contracts written first in Claude for Manufacturing**

The contracts README of the Claude for Manufacturing plugin states that all twelve of the plugin's skills are built and that both sides of every listed contract exist. A contract, in this plugin, is a file defining the data shape that one skill emits and another consumes. Each one was still written first, on purpose. The README's stated reason is that "defining a handoff after both sides are built means one of them is wrong."